**Whose upgrade to Claude Sonnet 5.6 touches requests, batches, and infrastructure alike?**

In the request, thinking budgets, forced tool use, and rejected advisors get replaced, advice arrives encrypted, and sampling parameters come out. Batches stay within 128,000 output tokens, and stored conversations replay through their originating account. Budgets allow for more text and image tokens, and image-coordinate rescaling code is updated. Callers on Claude Models on Google Cloud (Google managed) replace regional endpoints, and anyone holding a Priority Tier commitment plans capacity without it. Together these are the extra steps, beyond the shared ones, for taking Messages API code from Claude Sonnet 4.6 to Claude Sonnet 5.6.